The Client View (Basic) example is a page in the Meeting SDK web skill of the Zoom plugin, a Claude plugin for planning, building and debugging Zoom integrations. It lives in the anthropics/knowledge-work-plugins repository at `partner-built/zoom-plugin/skills/meeting-sdk/web/examples/client-view-basic.md`. The example describes itself as a minimal "get it to join" shape for Client View, the web option with the classic Zoom Web Client look. It is meant as the smallest possible starting point, used before more configuration is layered in.